Diego, a student building his first app to run inside Zoom, added the library with a script tag and gave it a tidy variable name. Now the page fails in Zoom with "SyntaxError: redeclaration."

The zoom-apps-sdk skill in the Zoom plugin (anthropics/knowledge-work-plugins) calls this global variable conflict the #1 gotcha. When the Zoom Apps SDK loads from the CDN script, it defines `window.zoomSdk` globally. Declaring a variable with the same name, as in `let zoomSdk = ...`, causes a SyntaxError in Zoom's browser.

Diego has two fixes. He can keep the CDN script and choose another name:

```javascript
let sdk = window.zoomSdk;
```

Or he can use the NPM import of the `@zoom/appssdk` package instead.